Claude for Financial Services comes with deployment support from Anthropic. Customers get a dedicated financial services solutions team along with tailored onboarding and training. For enterprise-wide rollouts, they also have access to consulting partners such as Accenture, Deloitte, KPMG, PwC, and Slalom. The offering is aimed at banks, insurers, asset and wealth managers, and fintech firms.